Nobody at a craft brewery wants to paste a permanent Claude API key into the Cloud Run service that writes its tasting notes. The developer would prefer that the service prove who it is with the Google service account already attached to it.

Workload Identity Federation (WIF) on Claude Platform allows that. Once a federation issuer, an Anthropic service account and a federation rule are set up, the service follows three steps:

1. It requests a Google-signed identity token from the metadata server.
2. It exchanges that token at `POST /v1/oauth/token`.
3. It calls the Claude API with the access token that comes back.

The returned `access_token` is short-lived. It starts with `sk-ant-oat01-`, and the accompanying `expires_in` value is a number of seconds. Workloads that use Claude Models on Google Cloud (Anthropic managed) don't need WIF and authenticate with Google Cloud credentials instead.